**Two Ways to Reach Coinversa Pulse Data: A Comparison**

Coinversa Pulse provides live trading data from Hyperliquid. Its Claude marketplace listing describes two routes to that data, one through Claude and one for builders.

| | Through Claude | For builders |
|---|---|---|
| Access | The Coinversa Pulse plugin and its tools | A REST API and live WebSocket streams |
| Data | Hyperliquid trading data | The same data, plus builder-DEX (decentralized exchange) revenue and user analytics |

**Through Claude.** A user asks questions in ordinary language. One request is to profile a Hyperliquid wallet, which works for any wallet and covers drawdown, win rate, biggest wins and losses, and PnL (profit and loss). The tools named in the listing fall into three families by prefix:

- Builder tools: `builder_cohorts`, `builder_fills`, `builder_journey`, `builder_leaderboard`, `builder_lifecycle`, `builder_orders`, `builder_overlap`, `builder_profile`, `builder_retention`, `builder_traders`
- Asset tools: `list_asset`, `list_assets`
- Tools for HIP-4 prediction and outcome markets: `hip4_cross_product_overlap`, `hip4_daily_volume`, `hip4_most_active`, `hip4_outcome`, `hip4_outcome_recent_trades`, `hip4_outcome_summary`, `hip4_outcomes`, `hip4_perp_position_context`, `hip4_questions`, `hip4_recent_settlements`, `hip4_top_traders`, `hip4_trader_outcomes`

These 24 names are only part of the plugin, which the listing says has over 100 read-only tools.

**For builders.** According to the listing, the data that Claude can draw on is also available programmatically, either from the REST API or over live WebSocket streams. The listing presents revenue and user analytics for builder DEXs as an addition to this offer for builders.